Chatting with an AI has a limit: the scientist steers each step, so the time savings stop once the scientist leaves. Delegating an entire workflow, and knowing whether to trust what comes back, addresses that limit. A learner who practices this comes away with a weekly reporting agent for their field and a tested skill that handles some of their work as they would. Claude Academy's beta course AI Fluency for Scientists covers it in "Learn to work agentically."